**An estimate of one sprint that leaves things out**

At a freight rail scheduler, an engineer proposes hosting a restricted container for the scripts that Claude Opus 5 writes to call train-tracking tools. He budgets a single sprint. His reviewer asks what the estimate covers.

The proposal is self-managed sandboxed execution, a do-it-yourself form of programmatic tool calling (Claude invoking tools from code). It offers safe execution on the company's infrastructure and full control over the execution environment. It is also complex to build and maintain, and the estimate should include:

- Managing the infrastructure.
- Managing inter-process communication.
- A protocol for running tool calls outside the sandbox, because the tracking tools depend on external resources.

This route fits when security is critical and Anthropic's managed solution doesn't meet the requirements. Otherwise, Claude Platform's Anthropic-managed version is enabled with a tool definition and has no infrastructure to run.